A brand manager for a fashion label is tired of translation tools that swap one word for another and ignore her house style. She asks how a tool could follow her rules while it translates. Reversia, a Claude-powered translation app for Shopify, handles this through a glossary system, which is the core of its product. The merchant defines rules, and Reversia injects them directly into Claude's prompt context, the text the model is given to work from, at translation time. This differs from simple find-and-replace word matching. Anthropic's Reversia case study explains the need: a conventional translation engine can swap words, but Reversia required a model that could apply brand-specific rules around tone, audience, and terminology without breaking the output. Claude Sonnet 4.6 was Reversia's primary translation model at the time.